**Which exceptions should I expect from the Anthropic C# SDK when a call fails?**

Two cover the main failure modes. The Anthropic C# SDK (the `Anthropic` NuGet package) throws `AnthropicApiException` when the Claude API answered your request with an error response. It throws `AnthropicIOException` when it couldn't connect to the API at all. The difference tells you where to look: the first means the server replied with an error, and the second means the connection failed.

Both types extend a common base class, `AnthropicException`, and so do the SDK's other exceptions. If you want one handler for anything the SDK throws, catch `AnthropicException`. To treat API errors and connection failures differently, catch the two specific types ahead of the base class.